**Q: We're setting up Claude Tag for our on-call rotation. Which channels, tools and recurring jobs make sense?**

Anthropic's "The Claude Tag guide for startups" gives an example setup under the name "Claude on call." For Slack channels to add @Claude to, it lists #on-call, #alerts-ci, #deploy-watch and #support-escalations. The example connectors, which link Claude to a team's tools, are GitHub, GitLab, Sentry, dbt, PagerDuty, Linear, Datadog, Jira, Grafana and incident.io. For threads and routines, the guide names incident response, a morning incident digest, a Monday on-call handoff, a daily health summary and an hourly incident recap.